A schoolteacher who recently began investing in Jakarta-listed stocks hesitates before linking her account to an AI assistant. Her worry is that a carelessly worded question might trigger a purchase or shift money around. The Claude marketplace listing for the Invezgo connector answers that directly: "All tools are read-only." It goes on to say that the connector "never places orders, moves funds, or changes your account." What it does is read, covering Indonesia Stock Exchange market data and the user's own Invezgo portfolio, watchlists, trading journal and trade summary. By the listing's account, then, asking Claude about a holding retrieves information and leaves the account as it was. If she chooses to trade afterward, she does so outside the connector. Connecting takes an OAuth sign-in and an active ADVANCE, PRIME, MAX or ELITE plan.